# Worked example: an order question, from request to response

A support app forwards a customer's question, "Where is my order #1234?", to a Claude Managed Agents session on the Claude API. It uses Send Events, the beta endpoint at `POST /v1/sessions/{session_id}/events`, with `$SESSION_ID` filling the path parameter.

The question is wrapped three times. It becomes a text block, `{"text": "Where is my order #1234?", "type": "text"}`. That block goes into the `content` array of an event whose type is `user.message`. The event then goes into the `events` array that forms the body.

```bash
curl https://api.anthropic.com/v1/sessions/$SESSION_ID/events \
    -H 'Content-Type: application/json' \
    -H 'anthropic-version: 2026-10-21' \
    -H 'anthropic-beta: managed-agents-2026-04-01' \
    -H "Authorization: Bearer $ANTHROPIC_API_KEY" \
    -d '{"events": [{"content": [{"text": "Where is my order #1234?", "type": "text"}], "type": "user.message"}]}'
```

The API key is presented as a bearer token, and the other three headers declare JSON content, the API version and the Managed Agents beta.

A successful call returns status 200 with this body:

```json
{
  "data": [
    {
      "id": "sevt_011CZkZGPp1iBcp4kaQSihUm",
      "content": [
        {
          "text": "Where is my order #1234?",
          "type": "text"
        }
      ],
      "type": "user.message",
      "processed_at": "2026-03-15T10:00:00Z"
    }
  ]
}
```

The array is called `events` in the request and `data` in the response. What `data` lists is the sent event itself, so the text in it is the customer's question. Comparing the two shows that `content` and `type` are unchanged, while `id` and `processed_at` are new.